Building a detailed go-to-market strategy, analyzing emerging product trends and creating a comprehensive quarterly report are all in-depth tasks. Anthropic listed these three on September 24, 2025 to illustrate what people might do with a Microsoft 365 Copilot agent that had just gained model choice. That agent was Microsoft's Researcher, which could from then on run on Claude Opus 4.1.